A structural-engineering study aid saves Claude's reasoning in a database table with a required signature column. Inserts fail whenever a hard beam problem is cut short while Claude Opus 5.6 is still working it out.

The app combines thinking with Resumable Messages, a Claude API beta (header `resumption-2026-10-08`) that lets a turn pause and continue with a token. A `thinking` block receives its signature only when the block completes. One that is still incomplete at the pause has no signature, which is expected and not a sign of damaged data.

The developer should apply the signature requirement to complete `thinking` blocks only, and resume the turn so that the block can finish. If the SDK resumes automatically and the turn reaches the app's limit or has no token, the incomplete block is found in `incomplete_content`, and `content` can be empty.